**How to scope Claude work for an online marketplace**

Suppose a secondhand furniture marketplace wants an assistant for buyers, an assistant for sellers, and a check on the listings that sellers post. These steps map that wish list onto Claude Platform.

1. **Start both assistants from the commerce agent guide.** It covers shopping agents and merchant agents, and it builds them from an open-source blueprint. The buyer's assistant is a shopping agent, and the seller's is a merchant agent.

2. **Treat listing checks as their own task.** Filtering what sellers write belongs to the content moderation guide, which presents techniques and best practices for using Claude in content filtering and in moderation generally.

3. **List the build paths.** There are three: the Messages API, the Claude Agent SDK and Claude Managed Agents. Each strikes a different trade between control kept by the developer and implementation offloaded to Anthropic. The commerce blueprint runs on all three, so adopting it doesn't settle this choice.

4. **Write down what the team is willing to run.** Consider three pieces. The agent loop is the cycle of model calls and tool results. Tool execution is the running of the tools that Claude asks for. The runtime is the environment where this happens.

5. **Match the answer to a path.** If the marketplace has two engineers who want to run none of those pieces, Claude Managed Agents fits, since Anthropic hosts the loop, the tool execution and the runtime. It is the path that offloads the most. A team that wants to hold on to more control should weigh the other two paths.